**What comes back after submitting a batch**

Submitting multiple Message creation requests to the Claude API with `POST /v1/messages/batches` produces a response that describes the new batch. A unique identifier such as `msgbatch_013Zva2CMHLNnXjNJJKqJ2EF` appears in `id`. Avoid validating that string against a fixed pattern or size, because ID format and length may change over time. The object type in `type` has the constant value `"message_batch"`. The returned object is called a `MessageBatch`.